**Q: How do I change what Word's own headings look like when I generate a file with the `docx` library?**

Define entries in `styles.paragraphStyles` that use the exact IDs of Word's built-in styles, such as "Title", "Heading1", "Heading2" and "Heading3". The docx-js.md tutorial in Anthropic's Resume Generator demo overrides the first-level heading like this:

```javascript
{ id: "Heading1", name: "Heading 1", basedOn: "Normal", next: "Normal", quickFormat: true,
  run: { size: 32, bold: true, color: "000000", font: "Arial" }, // 16pt
  paragraph: { spacing: { before: 240, after: 240 }, outlineLevel: 0 } }
```

A paragraph picks up the style through a `HeadingLevel` constant:

```javascript
new Paragraph({ heading: HeadingLevel.HEADING_1, children: [new TextRun("Heading 1")] })
```

`HeadingLevel.HEADING_1` uses the "Heading1" style, `HeadingLevel.HEADING_2` uses "Heading2", and `HeadingLevel.TITLE` uses "Title". The `id` has no space, while the `name` in this example does.